**Worked example: writing and reading Zoom Video SDK Windows structs**

The Zoom Video SDK for Windows defines plain C++ structs for many features. This example uses the field definitions in the Zoom plugin's Windows API reference to fill three of them and read a fourth.

Live stream details go into `ZoomVideoSDKLiveStreamParams`. All three fields are `const zchar_t*`, so a function can accept three such strings and assign them.

```cpp
void fillStream(ZoomVideoSDKLiveStreamParams& p, const zchar_t* rtmpUrl,
                const zchar_t* key, const zchar_t* broadcast) {
    p.streamUrl = rtmpUrl;       // RTMP URL
    p.streamKey = key;           // Stream key
    p.broadcastUrl = broadcast;  // Broadcast URL
}
```

`InvitePhoneUserInfo` has the same shape of three `const zchar_t*` fields, named `countryCode`, `phoneNumber` and `displayName`. `ZoomVideoSDKViewSize` holds two integers.

```cpp
void fillInvite(InvitePhoneUserInfo& info, const zchar_t* code,
                const zchar_t* number, const zchar_t* name) {
    info.countryCode = code;
    info.phoneNumber = number;
    info.displayName = name;
}

void fillSize(ZoomVideoSDKViewSize& size, int w, int h) {
    size.width = w;
    size.height = h;
}
```

File transfer progress is reported in `FileTransferProgress`. Its sizes, `transferredSize` and `totalSize`, are `unsigned long long`, and `percentage` is a `float`. Subtracting one size from the other gives the amount still to transfer.

```cpp
unsigned long long remaining(const FileTransferProgress& progress) {
    return progress.totalSize - progress.transferredSize;
}
```

Some structs cannot be filled this way from the reference alone, because it lists them with only a comment and no fields. They include `tagVideoPreferenceSetting` for video preference settings, `tagProxySettings` for proxy configuration, and the streaming join context, whose name is spelled `ZoomVideoSDKSteamingJoinContext` ("Steaming").